La Growth Machine, abbreviated LGM, describes itself as a multichannel sales outreach platform. It has a listing in the Claude marketplace for an extension that links the platform to Claude. The listing sums up the extension in one line: "Connect La Growth Machine to Claude — manage campaigns, leads, audiences and conversations directly from AI." The four areas named there are campaigns, leads, audiences and conversations.